Before developers can sign in from a shell to a self-hosted Claude Managed Agents server, the identity provider needs a registration with three properties. It uses the authorization code grant with PKCE, it carries no client secret, and it redirects to `http://127.0.0.1/callback`, unless the provider is one of those that need another redirect URI. The administrator creates this registration, and its type is a native application, also known as a "public" one.